The review-reputation skill in Anthropic's Small Business plugin matches the strength of a win-back offer to four segments of lapsed customers, describing what usually works for each. A high-value customer who left a bad review gets a personal call with no offer up front, because "the apology is the offer." A high-value customer with no complaint gets a note from the owner naming the last job. A mid-value customer of a seasonal business gets a timely reminder, with no discount needed. A low-value one-time buyer gets a single low-cost offer, and then outreach stops.